At sign-in to an LLM gateway through Microsoft Entra ID and the browser, Claude Desktop chooses whichever local port is free, so the application registration has to accept any local port. Entra permits that on a single platform, **Mobile and desktop applications**, which is added from the **Authentication** blade. Under its **Custom redirect URIs**, enter the address below character for character. Don't substitute `localhost` for the IP address, and don't drop the `/callback` path.

```text
http://127.0.0.1/callback
```

That address is the redirect URI for Claude Desktop gateway single sign-on with Entra ID.